Two prices per model, one for input tokens and one for output tokens, cover Claude's reasoning on the Claude API. Reasoning generated during the current request falls under the output price. Reasoning produced on a previous turn and still present in the context falls under the input price. The feature that generates this reasoning is called thinking, and the carried-forward pieces are thinking blocks. Claude Platform sets no third, thinking-specific rate, so the cost depends on which model's ordinary token prices apply.